**`servers`: the client's half of an MCP tunnel route**

`servers` is a list of names in `config/tunnel-client.yaml`, the tunnel client config of a Claude Enterprise MCP tunnel on Docker Compose. Every name in it matches an entry under `routes` in `config/mcp-proxy.yaml`, where the name is paired with the MCP server's internal URL. The stack needs at least one such route. Names use lowercase letters, digits, and hyphens only.

```yaml
# config/tunnel-client.yaml
servers:
  - name: search
```

```yaml
# config/mcp-proxy.yaml
routes:
  search: http://10.0.12.7:9000
```